**On my Linux laptop, does Claude Science run code in a virtual machine like it does on a Mac or Windows PC?**

It doesn't. On a Linux computer, turning on **Let Claude Science run code on this computer** in the Claude desktop app runs code directly on the computer, in a sandbox. The switch is under **Your computer** when you go to **Science** in the sidebar. Code can use your installed software, but your files are less protected than they would be in a virtual machine.

Check two versions first: the desktop app must be 19.28495 or later, and the Linux kernel must be 5.14 or later. On Team and Enterprise plans, an Owner must allow running code this way.